Tomás is wiring up a weekly report on the connectors that his university's staff cannot ask for in claude.ai, and he has to tell the administrator what kind of key to issue. The report reads from the List Connector Request Blocks endpoint of the Claude API, `GET /v1/organizations/connector_request_blocks`, where each block bars requests for one directory connector. Two credential types are accepted. One is an Admin API key with either the `read:connectors` or the `read:org_audit` scope. The other is a Compliance Access Key with the `read:compliance_org_data` scope, which is accepted only while the Compliance API is enabled. If it isn't enabled, Tomás needs the Admin API key. The endpoint is in beta, requires `anthropic-beta: ce-connectors-2026-09-16`, and serves Claude Enterprise organizations without HIPAA readiness enabled.